Translating a Claude call on Amazon Bedrock's `bedrock-runtime` endpoint from Ruby to PHP changes the token-limit spelling, the way text is read and the client setup. With an SDK version that predates API version `2026-10-21`, as models numbered 4.6 or lower need, Ruby looks like this:

```ruby
client = Anthropic::BedrockClient.new
message = client.messages.create(
  model: "global.anthropic.claude-opus-4-6-v1",
  max_tokens: 256,
  messages: [{role: "user", content: "Hello, world"}]
)
puts message.content.first.text
```

The Anthropic PHP SDK writes `maxTokens` in `messages->create` and reads `$message->content[0]->text`. Where Ruby passed no constructor arguments, PHP names `accessKeyId`, `secretAccessKey`, `region` and `securityToken` (the AWS session token) in `Bedrock\Client::withCredentials`.